**When to register the stdio server again**

A registration made with an absolute path refers to one specific location, and it has to be redone when the code lives somewhere else. This applies to users of the Managed Agents MCP server who registered its stdio transport by absolute path under the old `cma-mcp` directory of anthropics/claude-cookbooks. They need to repeat the registration from the example's new home in anthropics/claude-quickstarts, where the directory is called `mcp-server-typescript`.